**A click that follows a magnified view**

Your executor has just returned a magnified part of a webpage, and the next call is `left_click` with `{"type": "coordinate", "x": 640, "y": 410}` as its target. Those numbers refer to the whole viewport, not to the magnified image. In Claude's browser use tool (`browser_toolset_20260801`), supported models including `claude-opus-5-6` keep using full-viewport pixels after such an image, and the `region` that requested it uses them too. The member that produces the magnified view, and leaves the frame untouched, is `zoom`.